**Q: CopilotKit plus Claude Managed Agents, with charts in the chat. Any example?**

Yes: `copilot-kit-ag-ui/`, one of the Managed Agents quickstarts in Anthropic's claude-quickstarts repository. It is a personal finance assistant in a CopilotKit chat that communicates over the AG-UI protocol.

The bridge is the upstream npm adapter `@ag-ui/claude-managed-agents`, which maps each chat thread to a managed session and streams replies token by token. When the agent wants to show numbers, it calls custom tools that render inline in the conversation as interactive charts: payoff timelines, growth projections and budgets. Those charts carry sliders, and moving one recomputes the figures client-side.